`anthropic_beta_agent` is the resource type that declares a Claude Managed Agents agent in the Anthropic Terraform provider, which is in beta. This HCL defines an agent on `claude-opus-5-6` with web fetch and web search disabled:

```hcl
resource "anthropic_beta_agent" "assistant" {
  name  = "Coding Assistant"
  model = { id = "claude-opus-5-6" }
  tools = [{
    agent_toolset_20260401 = {
      default_config = { permission_policy = { auto = {} } }
      configs = [
        { web_fetch = { enabled = false } },
        { web_search = { enabled = false } },
      ]
    }
  }]
}
```

The default permission policy here is `auto`, under which a tool call can pause until the client approves or denies it.